A facilities engineer plotting two years of sensor readings notices that the chart looks thin in places and wonders whether some weeks were never recorded. The `/explore-data` skill, part of the data plugin in anthropics/knowledge-work-plugins, defines a set of checks for date and timestamp columns:

```
min date, max date
null dates
future dates (if unexpected)
distribution by month/week
gaps in time series
```

The minimum and maximum dates give the span of the readings, and null dates count rows with no date at all. Future dates are reported when they are unexpected, as they would be for readings already taken. The distribution by month or week shows how evenly records are spread, and the check for gaps in the time series addresses her suspicion about missing stretches directly.